**Q: Our agents have to run on AWS, and we want to hand them new operator instructions while a session is underway. Which AWS offering do we sign up for?**

Choose Claude Platform on AWS if those agents are Managed Agents. The feature you're describing is mid-conversation system messages, and Claude Platform on AWS lists it as available for both Managed Agents and the Messages API. In Managed Agents you send a `system.message` event, which applies to that turn and every later one. The event matters because the agent's own `system` field can't change during a session.

Amazon Bedrock (bedrock-runtime) doesn't list Managed Agents for this feature. Its only entry is the Messages API, and only through InvokeModel. Check your model as well: Claude Platform on AWS lists no Claude Mythos model for mid-conversation system messages.